Claude for Word is the document part of Anthropic's Claude for Microsoft 365. It edits with tracked changes, responds to comment threads, and updates content using company styles. It can also draft: when a user points Claude at a brief, a dataset, or a thread, Claude writes sections in the user's heading styles, populates tables in place, and keeps the document's numbering intact.